A graduate student studying crypto markets has a notebook of half-identified leads: a coin's nickname from a podcast, the name of a trading firm, and a handle ending in .sol. She has no long addresses for any of them and wants to be sure of what each one is before she studies it.

The Nansen plugin for Claude can resolve names. It finds a token, an entity, an address label, or a .eth or .sol domain, and its listing presents this as the step to take "before digging in." Her three leads fall under token, entity and domain. Signed in with a Nansen account, she asks Claude to find each one. From there she can move to the plugin's other abilities, such as token lookup for price and holders, or wallet analysis for portfolio and top counterparties.